**Can it change things, or only read them?**

Aiko, an engineering manager at a startup, is forming a new group to build a second product. She has to set up error tracking for it and asks whether Claude's link to her tracker can make or modify things, or whether it can only look.

It can do both. The Sentry connector for Claude includes five tools that create or update things in Sentry. Three of them create: `create_team`, `create_project` and `create_dsn`. Two of them update: `update_project` and `update_issue`.

Aiko's setup work corresponds to `create_team` for the new group and `create_project` for the new product. The connector's Claude marketplace listing also names creating projects among its capabilities. For later changes to an existing project or issue in Sentry, the relevant tools are `update_project` and `update_issue`.